**Q: Okay, I have to ask. Is the "Ralph" in Ralph Loop really the kid from The Simpsons? And what's the idea behind it?**

Yes, it is. The README for the Ralph Loop plugin for Claude Code says the approach is inspired by the Ralph Wiggum coding technique, which is named after the character from The Simpsons and embodies persistent iteration despite setbacks.

As a method, Ralph Loop is a development methodology based on continuous AI agent loops. Geoffrey Huntley sums it up as "Ralph is a Bash loop". In that description, a simple `while true` feeds an AI agent a prompt file over and over, which lets the agent improve its work iteratively until the task is complete.